**Q: How do I get rid of a regulator I no longer care about in regulatory-legal?**

Ask for it through `/regulatory-legal:customize`, but expect an alternative to deletion. The customize skill in the regulatory-legal plugin, part of Anthropic's claude-for-legal repository, has a guardrail telling Claude never to delete a section of the profile. When a user wants to "drop" a regulator, Claude is instructed to offer to mark it `[Monitor only]` instead.

The skill also has Claude explain what that label does: monitoring keeps the regulator's feed in the archive but pulls it out of the active digest. The regulator stops appearing in the digest you read, while its feed remains archived.